A café owner downloads a free lease template from a website and also receives a supplier agreement by email. Both look ordinary on screen, and she plans to have Claude fill in the first and tidy up the second in Word.

She should stop and consider where the files came from. Claude for Word should only be used with trusted documents. Files from external sources, such as downloaded templates, counterparty files, or files shared via email, can contain hidden instructions that manipulate the add-in into extracting data, modifying records, or performing destructive actions. This kind of attack is called prompt injection.

The instructions can be hidden in text, comments, tracked changes, headers, and footers, so a glance at the main paragraphs does not settle the question. If she does not trust a file, she should not use Claude for Word with it.